The `scripts/` directory of the hook-development skill in Anthropic's plugin-dev toolkit holds three utility scripts that serve as development tools for Claude Code hooks, the scripts that execute in response to events such as PreToolUse or Stop. They are `validate-hook-schema.sh`, which checks hooks.json; `test-hook.sh`, which runs hooks against sample input; and `hook-linter.sh`, which inspects hook scripts for common issues and best practices.